**Q: What kind of task is Programmatic Tool Calling on the Claude API really suited to?**

Programmatic Tool Calling (PTC), where Claude writes code that calls tools in the Code Execution environment, is an ideal fit when a task needs many tool invocations, the results are large, and later calls depend on earlier ones.

The Claude Cookbook PTC tutorial (November 24, 2025) uses an expense analysis with all three traits. Each employee may have 100+ expense line items to fetch, parse and aggregate. The `get_custom_budget` tool, which checks whether an employee has a custom travel budget exception, can only be called after the expenses show who exceeded the standard $5,000 quarterly limit. That ordering forms a sequential dependency chain: get the team, analyze the expenses, then look up custom budgets.